An amateur astronomy club is scripting an agent that plans the night's observing and asks the club's code where the telescope points. The developer has three pieces (send the request, connect to the event feed, handle what arrives) and has not settled their order.

The basic streaming loop for Anthropic's Managed Agents in Python is stream-first. The client opens the stream, sends the `user.message` while the stream is live, and then iterates over events, including `agent.custom_tool_use` requests for tools that the client runs itself.

```python
with client.beta.sessions.events.stream(session.id) as stream:
    client.beta.sessions.events.send(
        session.id,
        events=[{"type": "user.message",
                 "content": [{"type": "text", "text": "Plan tonight's targets."}]}],
    )
    for event in stream:
        ...  # handle events
```

This order belongs to the basic loop, which does not handle dropped streams or restarts. The more robust reference custom tool loop, which reads session history on start, expects the `user.message` to be sent before it begins.